A QA tester has been told that the new financial analysis package is uploaded and needs checking. Printing the whole response object gives him a wall of output, and he only wants to read Claude's analysis.

The package is a custom skill, uploaded expertise that Claude uses through the Claude API. The Claude Cookbook custom skills tutorial (October 15, 2025) tests one by sending a realistic prompt with sample data. For the Financial Ratio Analyzer, that means an income statement, a balance sheet and market data, plus a request for ratios and analysis. It then prints only the blocks whose type is `"text"`. In this shortened Python SDK version, `client` is an `Anthropic` client and `financial_skill_id` is the ID returned at upload:

```python
test_prompt = """Calculate financial ratios for this company:
Income Statement: Revenue $1,000M, Net Income $120M
Balance Sheet: Current Assets $500M, Current Liabilities $300M, Shareholders Equity $1,200M
Market Data: Share Price $50, Shares Outstanding 100M
Please calculate key ratios and provide analysis."""

response = client.beta.messages.create(
    model="claude-sonnet-5-5",
    max_tokens=4096,
    container={"skills": [{"type": "custom", "skill_id": financial_skill_id, "version": "latest"}]},
    tools=[{"type": "code_execution_20250825", "name": "code_execution"}],
    messages=[{"role": "user", "content": test_prompt}],
    betas=["code-execution-2025-08-25", "files-api-2025-04-14", "skills-2025-10-02"],
)

for content in response.content:
    if content.type == "text":
        print(content.text)
```

The request uses the beta Messages endpoint.